Nadia, a paralegal, pressed Escape by accident while editing a memo in Claude Docs. Her cursor left the paragraph, a button above the text seemed to be active, and she didn't know where she had ended up.

Escape leaves the text in Claude Docs, and it usually lands in the doc's toolbar above the text, on the doc tabs button at the start of that toolbar. Doc tabs are the doc's own tabs, named that way to avoid confusion with the Tab key.

This makes Escape the usual keyboard route into the doc's toolbar. Once Nadia is there, the Left arrow and Right arrow move between buttons, Home goes to the first button, and End goes to the last. Return, labeled Enter on Windows keyboards, uses the button she's on.